**A quick look from the terminal**

In the middle of a planning call, Ingrid, who runs engineering at a small meal-planning app, is asked which user profiles her organization has on the Claude API. She has a terminal open and an API key in an environment variable, and she does not want to write a program for a one-off question.

One curl command to the beta List User Profiles endpoint, `GET /v1/user_profiles`, is enough:

```bash
curl https://api.anthropic.com/v1/user_profiles \
    -H 'anthropic-version: 2026-10-21' \
    -H "Authorization: Bearer $ANTHROPIC_API_KEY"
```

The first header sets the API version to `2026-10-21`. The second passes the key stored in `ANTHROPIC_API_KEY` as a bearer token. All query parameters are optional, so this bare form returns the first page: at most 20 profiles, newest first, in `data`. If `next_page` is not `null`, Ingrid has further pages to fetch.